A nightly job written by Oluwaseun, a platform engineer at a publisher, lost its network connection while granting an editor more Claude spending room. The job sent the same call again and received an error. This is how the approve endpoint of the Claude Enterprise Admin API behaves (public beta, Enterprise plans with usage credits enabled). Calling `POST /v1/organizations/spend_limit_increase_requests/{spend_limit_increase_request_id}/approve` on a request that was already approved or already denied returns 400 with the message "spend limit increase request is already resolved". A repeated approval fails and does not succeed a second time.

The message is the same for both earlier outcomes, so it does not tell Oluwaseun which one occurred. He can read the `status` with `GET /v1/organizations/spend_limit_increase_requests/{spend_limit_increase_request_id}`, which requires the `read:spend_limits` scope.